Two developers both run Claude in Microsoft Foundry and hold approval for an Anthropic program. The first sells a product through which outside customers use Claude. That developer doesn't create the link, because the Anthropic account team links the Foundry organization in this situation. The second developer uses Claude for the company's own work and has no such customers. For the program to apply, this developer enters the Azure subscription's ID in Anthropic's Verification Portal and makes it a linked cloud account, which covers Claude in Microsoft Foundry alone.